**A colleague's older EFS setup has a role called `anthropic-efs-ingest`, with nothing in the middle. Will a new S3 bucket get names like that?**

No. For a new bucket in Enterprise Frontier Safeguards (EFS, in beta) customer-owned storage on Amazon S3, Anthropic gets access through seven IAM roles named `anthropic-efs-<RoleDigest>-<ending>`. `RoleDigest` is a 20-character value specific to your setup. Each role allows one kind of work, and the endings are `ingest`, `read`, `maintenance`, `media-erasure`, `verify`, `transcripts` and `review`.

Fixed names come from an earlier setup file. If your colleague's setup passed **Test setup** in the Claude Console, leave it alone. Applying a seven-role file in that setup's Terraform folder deletes the fixed-name roles and cuts off Anthropic's access.